Two contractors are building a film festival's scheduling agent, one in Python and one in TypeScript, and both wonder whether an action must wait for Claude's whole response. The SDK tool runner has an eager option, set so that a call can start before the response ends. With the beta browser and computer toolsets, where `browser` and `desktop` are instances of the team's own driver classes and `messages` holds the task, the calls look like this:

```python
runner = client.beta.messages.tool_runner(
    model="claude-opus-5-6",
    max_tokens=1024,
    tools=[browser, desktop],
    messages=messages,
    stream=True,
    run_tools_eagerly=True,
)
for stream in runner:
    print(stream.get_final_message())
```

```typescript
const runner = client.beta.messages.toolRunner({
  model: "claude-opus-5-6",
  max_tokens: 1024,
  tools: [browser, desktop],
  messages,
  stream: true,
  runToolsEagerly: true
});
for await (const stream of runner) {
  console.log(await stream.finalMessage());
}
```

The names differ by language: `tool_runner`, `run_tools_eagerly` and `get_final_message()` in Python become `toolRunner`, `runToolsEagerly` and an awaited `finalMessage()` in TypeScript.